**Q: I'm new to Anthropic's Compliance API and ran into the name `UserPreferenceListResponse`. I assumed it holds settings that the organization applies to everyone. Have I got that right?**

No, it concerns individual members. In Anthropic's Compliance API, the `UserPreferenceListResponse` object holds the personal preferences that a member of the organization has written in their settings. The API reference describes it as "The personal preferences a member of the organization has written in their settings."

You meet this object as the response type of the endpoint that lists organization members' personal preferences, which is in beta:

```
GET /v1/compliance/organizations/{org_uuid}/user_preferences
```

The organization appears in the path as `{org_uuid}`, but the preferences are the ones that members wrote themselves.